**Tier 2 (Modal) for hosting a Claude Agent SDK agent**

Tier 2, Modal, is the middle option in the Claude Cookbook's Docker, Modal, Kubernetes ladder for a Python Claude Agent SDK agent. It serves the same container image as the Docker tier behind a public HTTPS URL, with scale-to-zero and remote builds, and you operate nothing. Choose it when you want a callable endpoint today, traffic is bursty or zero most of the time, and a per-deploy bearer token is enough auth. The URL is public, and the token is the only thing gating it. Move up when you need real multi-tenant isolation or network-level egress control, or when your platform team requires workloads on their cluster.